Two calls to the same `/v1/messages` endpoint can be treated differently for data retention. If one uses only eligible features and the other uses code execution, the first is covered by legacy zero data retention (Legacy ZDR) for an organization that has the arrangement, while code execution is not. Coverage on the Claude Messages and Token Counting APIs follows the feature, not the URL. Code execution is excluded because it is marked "No" in Anthropic's feature eligibility table.